Choosing among three mass spectrometers, Inés has scribbled pros and cons on a whiteboard. The list treats price and service contracts as if they mattered equally, and she cannot see how the options stack up once everything is counted.

What she needs is a decision model, a tool taught in the Claude Academy course AI Fluency for Scientists (beta). The course defines a decision model as a table with three ingredients: the criteria for the choice, the weight of each criterion (how much it counts), and a score for every option. In Inés's case, the criteria might be cost, sensitivity and service, each weighted by importance, with each instrument scored against them. The course has learners ask Claude to build such a table, while the final choice stays with the scientist.